An app such as Claude Code or a third-party tool may hold an OAuth token issued to a member for your Claude Enterprise organization. Cutting off that access is nearly always instant and takes an hour at most, after which the app needs a new sign-in. To end these organization-issued tokens, whichever app has them, send the Admin API's beta sign-out request, `POST /v1/organizations/users/{user_id}/sign_out`, for that member.